`start-trusted-access-program-account-application`, an `aws bedrock` subcommand, begins a company's application to be an Enterprise Frontier Safeguards (EFS) platform on Amazon Bedrock:

```bash
aws bedrock start-trusted-access-program-account-application \
  --program-identifier anthropic-efs-platform \
  --region us-east-1
```

Its response contains an `applicationToken`. Placing that value in the link below produces the address that opens the Verification Portal. The finished link counts as a secret, and the applicant has an hour to open it.

```text
https://portal.anthropic.com/partner-login/aws#applicationToken=<application token>
```